Conditions stated in a `user.message` event have a weak point under the `auto` permission policy in Claude Managed Agents (beta). A tool result is never counted as your intent, yet it can serve as evidence that your condition is met. If you write that a call may run only once the tests pass, a tool result falsely reporting success can lead the server to allow that call.